A shell script that opens a Claude Managed Agents (beta) session stream and wants the agent's reply as it is generated has two ways to write the opt-in parameter. It can keep the brackets literal and put quotes around the URL, because a shell reads `[]` as a glob pattern. It can also percent-encode them, which turns `[]` into `%5B%5D`. Both forms name the same `event_deltas[]` query parameter:

```text
/v1/sessions/{session_id}/events/stream?event_deltas[]=agent.message
/v1/sessions/{session_id}/events/stream?event_deltas%5B%5D=agent.message
```

The request is a `GET`, and `agent.message` is the event type to preview.